`screen-deal`, a slash command in the private-equity plugin of Anthropic's anthropics/financial-services repository, accepts one optional argument: the path to a file holding a CIM (confidential information memorandum) or a teaser for the deal. Its front matter shows the hint for that argument:

```
argument-hint: "[path to CIM/teaser file]"
```

When a path is given, the command tells Claude to use that file. With no path, Claude is told to ask the user for the deal materials or a description of the deal.